**Q: I gave the invoice number. Why does the TRES skill want a date too?**

Because you gave no transaction hash. In that case the `tres-invoice-bill-matching` skill in the TRES Finance plugin for Claude Code tells Claude always to ask for the transaction date or an approximate date range before moving on. The skill's reason is that ledger volume is high and date is the single most useful filter for narrowing candidates. It says date matters in both directions, transaction to bill and bill to transaction. Claude is also told to invite you to supply the hash: "If you happen to have the tx hash, paste it now — it pins the match exactly."